**Q: Is Microsoft Foundry supported in the Anthropic Java SDK, and what's the dependency?**

Microsoft Foundry is supported through the add-on artifact `com.anthropic:anthropic-java-foundry`. It goes in your build together with the base `anthropic-java` dependency, and both should carry the same version:

```kotlin
implementation("com.anthropic:anthropic-java:3.27.0")
implementation("com.anthropic:anthropic-java-foundry:3.27.0")
```

The add-on provides `FoundryBackend`, the Foundry implementation of the SDK's `Backend` type. Create one with either `FoundryBackend.fromEnv()` or `FoundryBackend.builder()`, then give it to `.backend()` on `AnthropicOkHttpClient.builder()`:

```java
AnthropicClient client = AnthropicOkHttpClient.builder()
    .backend(FoundryBackend.fromEnv())
    .build();
```

The `AnthropicOkHttpClient` class comes through the base dependency, which is why that artifact stays.